Something looked off to the reviewer of a wine-pairing app: the tasting notes for one dish read unlike all the others. The app's Claude SDK resends declined requests to backup models, so she wants to know which model wrote those notes, and whether the resend received its credit.

Her setup is client-side fallback, a beta feature of Claude Platform in which SDK middleware retries a refused request on models that the developer lists. The response itself answers both questions. Its `model` field and its `fallback` blocks show which models ran. For the fallback credit, the field to read is `usage.fallback_credit`, which tells her whether the credit applied.

That credit check works on a non-streaming response. She therefore reproduces the odd request with streaming off, then prints `model`, the `fallback` blocks and `usage.fallback_credit` together.